At the end of term, an essay-feedback service gathers all of a college's submissions into one bulk job and marks each request to be paid by the college. When the results come back, those entries show `errored` with `invalid_request_error`.

The service combined two Claude API features that don't work together: Message Batches, and linked billing, the Claude Platform beta that charges requests to a customer's own Claude organization. A request inside a batch can't bill a customer. The failure appears in the batch result for that request and carries no error code.

To process the essays in a batch, the developer sends the requests billed to the service's own organization. That route is closed to an organization that Anthropic has limited to billing customers, since such an organization can't use Message Batches at all.